**Sending task telemetry to a gRPC collector**

An observability engineer wants activity data from his company's Cowork tasks to land in the same gRPC collector that the rest of his services use. The company runs a third-party (3P) deployment of Claude Desktop on a mix of Macs, Linux workstations and Windows PCs.

Claude Desktop v1.20186.0 (2026-07-09) added support in 3P deployments for exporting Cowork task telemetry over gRPC, selected with this setting:

```
otlpProtocol: grpc
```

Two conditions came with it. The support was added for macOS and Linux, and it applies when no network proxy is configured. He can use `otlpProtocol: grpc` for the Macs and Linux workstations that have no proxy set. The Windows PCs, and any machine with a configured network proxy, fall outside what that release added.